**How does the Agent Proxy find my secrets file on a VM?**

*I copied the file to `/etc/agent-proxy/secrets.yaml` on our Linux VM. What tells the self-hosted Agent Proxy to use it?*

The environment variable `SELF_HOSTED_AGENT_PROXY_SECRETS_FILE` points the proxy at its secrets file, the YAML file whose entries name where each credential value is. On the proxy's VM, open a drop-in file for the proxy's unit, its systemd service file:

```bash
sudo systemctl edit agent-proxy
```

Add these lines and save:

```ini
[Service]
Environment=SELF_HOSTED_AGENT_PROXY_SECRETS_FILE=/etc/agent-proxy/secrets.yaml
```

Then restart the proxy:

```bash
sudo systemctl restart agent-proxy
```

Check right away that `/readyz` answers 200. The proxy doesn't start if the file doesn't parse, and a long outage can end running runners.